Five kinds of disclosure close an initiation report drafted with Anthropic's initiating-coverage skill. The analyst certification comes first, followed by important disclosures, disclosures specific to the company, legal entity disclosures and any other regulatory disclosures. They appear with the appendices from page 35 onward, under the heading "Required Disclosures" in the skill's equity research report template on GitHub (anthropics/financial-services).